**Claude Desktop folder limits and their effect on Claude Duet for Mac**

A limit on Claude Desktop's folders, set in Organization settings, reaches beyond Claude Desktop. Once an organization has that limit, folders aren't available in Claude Duet for Mac. Folders are the feature that lets Claude search and read files in folders a member adds in Settings > This Mac. Admins on Team plans, or on Enterprise plans in the Mac app's private beta, should expect the feature to be unavailable in Claude Duet rather than narrowed to match the limit.